Duplicated posts, dropped posts and dates approved twice are the damage done when a content calendar is rebuilt from scratch on every run. In one bad example, an owner asks for another month of posts, a fresh 30-day calendar is built, and two rows collide with posts already scheduled in HubSpot. Because a lasting calendar is what separates a content operation from a campaign generator, the gotchas file of Anthropic's social-content-engine skill (small-business plugin) calls the calendar the durable artifact.